# Scripts, References and Assets Compared

A skill for a Claude Code plugin may bundle optional files next to its `SKILL.md` instruction file. The skill-development skill in Anthropic's plugin-dev toolkit sorts these files into three directories, which differ in their contents and in how they relate to Claude's context.

| Directory | Contents | Relation to context | Illustrative file |
|---|---|---|---|
| `scripts/` | Executable code (Python, Bash, etc.) | May be executed without being loaded | `scripts/rotate_pdf.py` |
| `references/` | Documentation and reference material | Loaded as needed | `references/api_docs.md` |
| `assets/` | Files used in Claude's output | Not intended to be loaded | `assets/slides.pptx` |

Scripts belong in a skill when the same code is being rewritten repeatedly or when deterministic reliability is needed, as with a script for PDF rotation tasks. The skill-development skill credits them with being token efficient and deterministic. It adds a caveat: Claude may still have to read a script to patch it or to make environment-specific adjustments.

References inform Claude's process and thinking. Database schemas, API documentation, domain knowledge, company policies and detailed workflow guides all fit here. Because Claude loads a reference file only when it determines the file is needed, `SKILL.md` stays lean.

Assets end up in what Claude produces. Templates, images, icons, boilerplate code, fonts and sample documents that get copied or modified are the listed use cases. According to the skill-development skill, keeping them in their own directory separates output resources from documentation and lets Claude use the files without bringing them into context.